**Claude Tag charts without a warehouse connection**

Claude Tag can produce charts even when no data warehouse has been connected to it. In that situation it works from numbers that people have posted in the channel. Request volume in a triage channel is one example of what it can chart this way. Running warehouse queries for a metric is a separate capability that depends on the warehouse connection.